Scheduling a daily import on the assumption that yesterday's Claude Enterprise engagement data is always ready at a set hour is unreliable: upstream pipelines sometimes run late, and freshness differs between queries. A gap that lasts far beyond the typical 1-day lag usually points to a pipeline failure at Anthropic, and a persistent one should go to support. To learn which day is the newest available, read the 400 error that the Claude Enterprise Analytics API engagement and adoption endpoints return for a date that isn't ready yet.